# How to put an internal load balancer in front of Claude apps gateway

These steps build the front end for Claude apps gateway, the private sign-in endpoint for Claude Code, when it runs on Amazon ECS Fargate. They come from an example configuration meant to be adapted, not a supported production deployment. `$PRIVATE_SUBNETS`, `$ALB_SG` and `$VPC_ID` hold your private subnets, the load balancer's security group and your VPC.

**1. Create an IPv4-only internal Application Load Balancer (ALB).** Keep `--ip-address-type ipv4`. A dual-stack internal ALB publishes AAAA records in public ranges, and the `/login` private-network check rejects those.

```bash
ALB_ARN="$(aws elbv2 create-load-balancer --name claude-gateway \
  --scheme internal --type application --ip-address-type ipv4 \
  --subnets $PRIVATE_SUBNETS --security-groups "$ALB_SG" \
  --query 'LoadBalancers[0].LoadBalancerArn' --output text)"
```

**2. Create the target group.** It forwards HTTP to port 8080 on IP targets and probes `/readyz`.

```bash
TG_ARN="$(aws elbv2 create-target-group --name claude-gateway \
  --protocol HTTP --port 8080 --vpc-id "$VPC_ID" --target-type ip \
  --health-check-path /readyz \
  --query 'TargetGroups[0].TargetGroupArn' --output text)"
```

**3. Add the HTTPS listener on port 443.** Supply your AWS Certificate Manager (ACM) certificate and name the TLS policy. Without `--ssl-policy`, the listener uses `ELBSecurityPolicy-2016-08`, a legacy default that still allows TLS 1.0 and 1.1.

```bash
aws elbv2 create-listener --load-balancer-arn "$ALB_ARN" \
  --protocol HTTPS --port 443 \
  --ssl-policy ELBSecurityPolicy-TLS13-1-2-2021-06 \
  --certificates CertificateArn=<your-acm-certificate-arn> \
  --default-actions Type=forward,TargetGroupArn="$TG_ARN"
```

**4. Lengthen the idle timeout.** Moving it from 60 seconds to one hour leaves a margin above the gateway's streaming keepalive.

```bash
aws elbv2 modify-load-balancer-attributes --load-balancer-arn "$ALB_ARN" \
  --attributes Key=idle_timeout.timeout_seconds,Value=3600
```